A municipal library runs a reading-list agent built on the Claude Agent SDK. It lives in a process on a machine the library's lone developer keeps alive, and she wants to hand that job off without rethinking her design from scratch.

Claude Managed Agents (beta, header `managed-agents-2026-04-01`) fits, because it uses ideas she already knows: agents, tools and sessions. What changes is the location. An Agent SDK program executes in a process its owner operates, while Managed Agents executes in Anthropic's infrastructure.

Her migration is therefore mostly translation work. She takes each SDK configuration object and finds its API-side counterpart: `ClaudeAgentOptions(...)` becomes an agent made with `client.beta.agents.create(...)`, and `ClaudeSDKClient(...)` becomes a session made with `client.beta.sessions.create(...)`. Anyone doing this on Amazon Bedrock should read about Claude Managed Agents for Amazon Bedrock first, since some details differ there.